A graduate student running simulations on a Mac mini has installed the plugin for texting Claude Code and granted Full Disk Access. She saw `Plugin is now active.`, texted herself, and nothing reached the session.

Installation is only part of the setup for the iMessage channel, the macOS plugin that pushes iMessage texts into an open Claude Code session (channels are in research preview). Two steps remain. First she exits Claude Code and restarts it with the channel flag:

```bash
claude --channels plugin:imessage@claude-plugins-official
```

Next, at the Claude Code prompt, she reconnects the plugin's MCP server so that it starts with Full Disk Access:

```
/mcp reconnect plugin:imessage:imessage
```

Claude Code prints `Reconnected to plugin:imessage:imessage` when the server starts. From then on, a message she sends to herself reaches Claude as long as the session stays open.